**Easily confused: an archived agent versus an archived subagent**

The error name `agent_archived_error` suggests that it appears when a deployment's agent is archived. For scheduled deployments in Claude Managed Agents (beta, `managed-agents-2026-04-01`), which create a session at each cron occurrence, the documented trigger for it is an archived *subagent*. The cases end very differently.

| Event | When the deployment reacts | Run record | Resulting state |
|---|---|---|---|
| Subagent archived | Next trigger | Failed run, `agent_archived_error` | Paused |
| Agent archived | Same operation | None | Archived |
| Agent deleted | Next scheduled trigger | None | Archived |

The subagent case is recoverable. Remove or replace the subagent in an update to the agent, update the deployment with the same agent ID in `agent`, then unpause. The middle step matters because a deployment stays on its agent version even when the agent changes. Resubmitting the agent ID brings it to the latest version, the one without the archived subagent.

The other two rows are final. An archived deployment's schedule stops, it can't be modified, and it creates no further sessions. The outcome matches calling `client.beta.deployments.archive(id)` directly, which is the third way a deployment becomes archived.

This difference shapes diagnosis. A deployment with a fresh `agent_archived_error` run points to a subagent. One whose run history simply ends, with no failed record to explain it, calls for a look at whether its own agent was archived or deleted.